# Code review: a Claude Code wrapper that drops answers

The change adds a shell step that runs Claude Code non-interactively and keeps the reply:

```bash
claude -p "Run the test suite in the background and report the result" \
  --allowedTools "Bash" \
  --output-format json \
 | jq -r '.result'
```

**Comment 1: the filter loses earlier turns.** The prompt asks for background work, which can start another turn. In that case `result` carries just the last turn's text. Claude Code v2.1.353 or later adds `earlier_results`, a list of strings ordered oldest first, and includes it only if Claude answered in an earlier turn. Please change the last line so that earlier answers print before the final one:

```bash
 | jq -r '.earlier_results[]?, .result'
```

**Comment 2: know the waiting cap.** By default Claude Code stops background work 10 minutes after Claude's most recent turn and throws away its partial results. Work can run past that point while a background command from the main conversation is running or a self-paced `/loop` wakeup is pending. If this step later relies on other background work, set `CLAUDE_CODE_PRINT_BG_WAIT_CEILING_MS` to a value in milliseconds, or to `0` for no cap.

**Comment 3: a caution for the follow-up.** Replacing this pipeline with a program that passes `--input-format stream-json` brings a new failure mode. If that program closes both stdin and stdout, background commands and Monitor watches can stop before they finish, and stderr shows `Nothing reads the output any more`. The program should continue reading stdout until the run exits.